**Q: Is there a quicker way for admins to set up auto-connect than pasting issuer URLs into our settings? Is it mandatory, and does it only cover Claude-signed assertions?**

The quicker way is express admin setup, part of Enterprise Managed Auth for Claude connectors on Team and Enterprise plans. It is optional but recommended, and it works for both identity provider-issued and Claude-issued assertions.

The administrator clicks **Connect** in Claude's auto-connect setup and approves a single consent screen. Claude then sends your server the issuer URL, and your server returns its tenant ID for the workspace if you use one. Build it after your server already meets the Enterprise Managed Auth authorization server requirements, since it is an addition to them.